# Resumable Messages on Claude Platform: availability and failure behavior

Resumable Messages is a beta feature of Claude Platform, enabled with the beta header `resumption-2026-10-08`. A response can end with a resumption token, and a later request, called a resuming request, sends that token to resume the unfinished turn.

## Models

Fourteen models support the beta:

- Fable: claude-fable-5-2, claude-fable-5-1, claude-fable-5
- Mythos: claude-mythos-5-2, claude-mythos-5-1, claude-mythos-5
- Opus: claude-opus-5-6, claude-opus-5-5, claude-opus-5, claude-opus-4-8
- Sonnet: claude-sonnet-5-6, claude-sonnet-5-5, claude-sonnet-5
- Haiku: claude-haiku-5-5

## Platforms

Every platform that offers the feature offers it in beta. These are the Claude API, Claude Platform on AWS, Microsoft Foundry, Claude Models on Google Cloud in both its Anthropic managed and Google managed forms, Amazon Bedrock, and Amazon Bedrock (bedrock-runtime). Neither Bedrock option is available in AWS GovCloud. On bedrock-runtime the feature works through InvokeModel only, and Converse does not support it.

## Which recovery steps apply

Other Claude Platform features have their own instructions for handling a response that stops. Once a request enables Resumable Messages, the Resumable Messages fixes replace those instructions for the same stop. A developer who adds the feature to an existing application should therefore review the stop handling that was written before.

## When resumption is impossible

The API does not fall back to a fresh turn. If it can't resume, it returns an error and leaves the turn unstarted. These errors are 400 `invalid_request_error` responses, and `error.details.error_code` holds a code that begins with `resumption_`. The four codes are `resumption_request_changed`, `resumption_token_invalid`, `resumption_token_unusable` and `resumption_token_required`.